An in-house lawyer at a publishing house has a call with her outside firm tomorrow and wants to arrive knowing which pushback on a subpoena is worth making.

The subpoena-triage skill in Anthropic's claude-for-legal litigation-legal plugin tells Claude to draft an objections framework: a structured outline of which objections apply and why. It is not the final objections letter. The user finalizes that, often with outside counsel.

Each objection in the outline has three parts. The legal basis cites the pinpoint from the forum's rule that Claude researched in Step 0 of the skill. The specific application names which categories and which custodians in this subpoena the objection covers. The strength rating is strong, reasonable or weak. She can run `/subpoena-triage` with the path to the subpoena and bring the outline to the call.